`evaluation.evaluated_permission.type` is a nested field on Claude Managed Agents (beta) tool-use events evaluated under the `auto` permission policy. It repeats the event's top-level `evaluated_permission` string, so a client may read whichever is more convenient. For `ask` and `deny` outcomes the nested object also has a `reason_code`, which is meant for branching and audit records and should not be displayed to end users.

```json
{
  "evaluated_permission": "deny",
  "evaluation": {
    "type": "auto",
    "evaluated_permission": {"type": "deny", "reason_code": "high_risk"}
  }
}
```